**Before launch, my manager wants an accuracy number for our Claude comment filter. Where do I find a method for producing one?**

Use the Claude Cookbook's classification recipe at https://platform.claude.com/cookbook/capabilities-classification-guide. Content moderation is a classification problem: each comment goes in, and Claude assigns it a label, such as violation or no violation. The techniques that recipe uses to evaluate a classifier therefore also tell you how accurate your Claude-based moderation system is.

You need labeled examples to test against. Collect comments that should be flagged and comments that should pass, and include hard edge cases. "The main actor really killed it!" is a useful one, because "killed it" is a metaphor and the comment should be allowed. After deployment, keep assessing the system regularly with metrics such as precision and recall, and refine the prompt from what you find.